**Where subagent support comes from**

Farah leads a small team that wants an agent to farm out side tasks to helpers and collect the results. One of her projects calls Claude's Messages API directly, another is built on the Agent SDK, and a third uses Claude Managed Agents. She wonders whether all three need the same hand-written delegation code.

Those helpers are called subagents, and how she gets them depends on the product. The Agent SDK has its own subagent support, and so does Claude Managed Agents, so those two projects can use what the product provides. With the Messages API, she builds a subagent herself as a separate request with its own `messages` array. That request sees the context she gives it and returns its answer to the main agent. When the pieces of a task are independent, she sends them together so they run in parallel.